Ten rounds of tool use per query is the cap in the Python "Build an MCP client" chatbot, which pairs `claude-haiku-5-5` with a Model Context Protocol server through MCP Python SDK 2.4.0 or higher. The user's query joins `self.messages`, and each iteration of `range(MAX_TOOL_TURNS + 1)` calls `self.anthropic.messages.create` with `model=ANTHROPIC_MODEL`, `max_tokens=MAX_TOKENS`, `system=SYSTEM_PROMPT`, `messages=self.messages` and `tools=self.tools`. A request for more tools on the last iteration ends the loop with a note:

```python
MAX_TOOL_TURNS = 10

if turn == MAX_TOOL_TURNS:
    final_text.append(f"[Stopped after {MAX_TOOL_TURNS} tool-use turns]")
    break
```

The method containing this loop is `process_query`.